Forking the whole SDK is the plan on the table at a company that makes a Java tide-and-surf briefing app. The team likes OkHttp but wants a change in how the HTTP client behind its Claude API calls is set up.

A fork is more than the Anthropic Java SDK asks for. The first move is to try the SDK's available network options, before the default client is replaced at all. If they don't cover the need, a customized `OkHttpClient` takes three steps:

1. In the build file, put `anthropic-java-core` where `anthropic-java` was.
2. Copy the `OkHttpClient` class from the `anthropic-java-client-okhttp` artifact into the app's code, and make the changes in that copy.
3. Construct `AnthropicClientImpl` or `AnthropicClientAsyncImpl` with the customized client.